**Q: New semester, new classes, and I moved my bar date. How do I update what the law-student plugin knows about me?**

The law-student plugin in Anthropic's claude-for-legal repository gives you three routes. For a quick change, edit the plain text config file directly at `~/.claude/plugins/config/claude-for-legal/law-student/CLAUDE.md`. The other two are commands:

```
/law-student:cold-start-interview --redo
/law-student:cold-start-interview --check-integrations
```

The first runs a full re-interview, and the second re-checks what is connected. Your changes are typical ones. According to the cold-start-interview skill, the settings students most commonly tweak later are the class list, the bar jurisdiction or exam date, and the learning-style default, which is either drill-me (questions and pushback) or explain-to-me (explanation first, then testing).